# Worked example: from a bug report to a pull request with Claude Code

Claude Code is Anthropic's agentic coding tool, which reads a codebase, edits files, and runs commands. This example follows a developer who fixes a login bug from the terminal.

**Describe the problem.** The developer starts Claude Code in the project and pastes the error message. A description of the symptom would also work. Claude Code traces the issue through the codebase, identifies the root cause, and implements a fix. New features start the same way: you say what you want in plain language, and Claude Code plans the approach, writes the code across multiple files, and verifies that it works.

**Cover the module with tests.** The auth module has no tests, so the developer passes that task directly on the command line:

```bash
claude "write tests for the auth module, run them, and fix any failures"
```

Writing tests for untested code is one of several tedious jobs that Claude Code handles. Others include fixing lint errors across a project, resolving merge conflicts, updating dependencies, and writing release notes.

**Look at the changes.** To review diffs visually, the developer runs `/desktop` in a terminal session, which continues that session in the Desktop app. The command requires a supported platform and sign-in.

**Commit the work.** Claude Code works directly with git, so one request is enough:

```bash
claude "commit my changes with a descriptive message"
```

It can stage changes, write commit messages, create branches, and open pull requests, so the developer finishes by asking it to open one for the fix. In CI, Claude Code can also automate code review and issue triage through GitHub Actions or GitLab CI/CD.